Placing the Claude Enterprise MCP tunnel stack on tainted Kubernetes nodes involves two separate questions for a Helm install: whether the pods can run on those nodes, and whether they stay there. The chart has a value for each. Handling the taints calls for `tolerations`. If the pods should also be kept on the tainted nodes, add `nodeSelector` as well.